Meera runs a small online shop selling handmade ceramics and takes her customers' payments through Razorpay. She already spends part of each day in Claude drafting product descriptions, and she would like to ask about her sales data in the same place.

The Razorpay listing in the Claude marketplace on claude.com addresses this. Its tagline reads "Turn Claude into your Razorpay Dashboard Assistant", and the listing says that merchants can access their Razorpay merchant data directly from Claude. The page is at https://claude.com/marketplace/plugins/razorpay and has an "Add to Claude" link, which opens in a new tab. According to the listing, a merchant like Meera can then query payments, orders, refunds and settlements through natural conversation, all without leaving her AI workflow.